**Parallel tasks with separate reviews in Slack**

Independent tasks given to Claude in Slack can progress simultaneously, with each one open to review apart from the others. The mechanism is one session per thread: a newly opened thread gets a session of its own inside a sandbox of its own. You get this arrangement by fanning out work with Claude Tag, which is done by listing the tasks in a channel thread and asking Claude to start a thread for each.